A folder lands on Sara's desk with a renovation project inside: written reports, specifications, several lists, drawing sheets saved as PDF and some CAD drawings. She is a junior surveyor, and her job is to turn all of it into a measured list of quantities.

Plintify, a plugin for Claude devoted to Italian construction documentation, includes the skill `computo` for this task. It gives the method of the computista, the quantity surveyor, for writing a computo metrico (bill of quantities) or a computo metrico estimativo (its estimative form). The starting point is the project's own papers. The listing names them as reports (relazioni), the capitolato, lists (elenchi), drawing sheets in PDF (tavole) and extracted DWG drawings. Those are the kinds of material in Sara's folder, with the DWG drawings taken in extracted form.